# Worked example: spend refusals while testing a linked billing app

A developer is building an OAuth app with linked billing, the Claude API beta that charges requests to a customer's linked Claude organization. The app isn't live yet, and one pilot customer has linked.

Midway through the month, the pilot's requests begin to fail on `/v1/messages`:

```json
{
  "type": "error",
  "error": {
    "type": "billing_error",
    "message": "...",
    "details": {
      "error_code": "linked_organization_spend_limit_reached"
    }
  }
}
```

The HTTP status is `402`, and nothing in the body names the limit involved. The developer asks a person with the Admin or Billing role at the pilot to open the Claude Console and check three things.

1. **Credit balance, on the Billing page.** It's above $0 USD. That alone settles nothing, because some credits can't pay for these requests, and a request sent shortly after a purchase can still be refused until the purchase applies.
2. **Monthly spend limit, under Spend limits.** The organization has room left.
3. **The cap for this app, under Linked platforms.** The pilot set a cap on the app's page, which replaces their default cap for all linked platforms. It's $50 USD, and it has been reached.

Normally the customer could raise the cap. While an app isn't live, however, $50 USD is the ceiling, so this refusal continues until the next month begins in UTC. Resending the same request won't help in the meantime.

The developer's organization is one that Anthropic limited to billing customers, and during development the team also linked a user profile to their own organization, the one that owns the app. That link works only while the app's status is **Testing**. Afterward, billing that profile returns `403 linked_billing_required`, and the request must bill a customer's profile.